# Troubleshooting: Cowork reports every file write as blocked

**Symptom.** In a Cowork session in the Claude Desktop app, Claude says it cannot save files to the folder the user connected. The reason it gives is a protected location or a path outside the connected folder.

**Likely cause.** The organization's Claude Code managed settings include `allowManagedPermissionRulesOnly`. Administrators deploy that key because developers can otherwise add their own entries to `permissions.allow`; lists of this kind, `allowedMcpServers` included, stay open until the matching `allowManaged*Only` key is deployed where one exists. Cowork, however, runs on Claude Code and supplies its own allow rules for its working folders. Under the lock, edits in those folders are no longer pre-approved. If the session is one that asks before edits, Cowork has no way to display the permission prompt, and each write comes back as blocked.

**Fix.** Leave the lock in place and allow the folders in managed settings:

```json
{
  "allowManagedPermissionRulesOnly": true,
  "permissions": {
    "allow": [
      "Edit(~/CoworkProjects/**)"
    ]
  }
}
```

Replace `~/CoworkProjects` with the folders your users really connect. Absolute paths use the `//` form.

**Where to put it.** The rule belongs in the managed source that Claude Code selects on the affected machines. For an MDM-managed fleet that means the MDM policy, which accepts the same keys, and not a separate `managed-settings.json`.

**Confirm.** Once the policy is deployed, start a new Cowork session and ask Claude to save a file under the allowed folder.

**Related check.** The same lock affects deny and ask rules. Any that the organization depends on need to be moved into managed settings as well.